`capability_access_all` and `capability_access_all_ga`, the blanket product-feature grants that can appear in a Claude Enterprise custom role's permissions in the Admin API, have three exclusions. Neither covers model access. Neither covers the admin-panel permissions, whose names begin with `permission_`. Neither covers `inference_hooks_inspection`, which a role holds only when a row in its permission list names it. These limits apply to both variants, including the one described as every product feature.